Hundreds of claude.ai projects exist at a regional school district, one per course team, yet a name-lookup routine sends a single HTTP request and treats the reply as the full list.

That reply may be only the first page. In the Claude Enterprise Analytics API, Get Chat Project Usage (for `claude_proj_` IDs) and Get Project Usage (for `chan_` IDs) both page their results. The routine should repeat each request with `page` set to the `next_page` value from the last response, and stop once `next_page` is `null`. The SDK and the `ant` CLI can run that loop on the developer's behalf.

The beta cost report by project in the Usage and Cost Analytics API, open to Claude Enterprise organizations with project tag access, ends on a different signal: `has_more` being `false`. Even after the last page, either name endpoint can leave a project without a name.